A research engineer named Tomás wants to run a recurring discussion group inside the Model Context Protocol (MCP) project. He reads the list of contributor roles, expecting to find what a group lead does and who can overrule whom, and finds neither.

The MCP Contributor Ladder covers what each contributor role requires and grants, but it leaves both of his questions to other documents. Authority between roles is defined in MCP's Governance document. The group-level roles are defined in the Working Groups and Interest Groups document: WG Member and WG Lead for working groups, and IG Facilitator for interest groups.

Tomás should read Working Groups and Interest Groups for the facilitator or lead role, and Governance for questions of authority. The ladder does tell him one relevant thing: Members are eligible to serve as WG Lead or IG Facilitator.